**Q: I can't find anything called `FederationIssuers` on the Go client. How do I create, read, list and update federation issuers?**

The resource is nested one level deeper than you're looking. In the Anthropic Go SDK (anthropic-sdk-go), it is `client.Organization.Federation.Issuers`. `New` sends POST /v1/organizations/federation_issuers with an `anthropic.OrganizationFederationIssuerNewParams` body, and `List` sends GET to that path with an `anthropic.OrganizationFederationIssuerListParams` query. For one issuer, the path is /v1/organizations/federation_issuers/{federation_issuer_id}: `Get` uses GET with only the ID, and `Update` uses POST with the ID and an `anthropic.OrganizationFederationIssuerUpdateParams` body. `New`, `Get` and `Update` each return `*anthropic.FederationIssuer` and an error.

```go
// client is your SDK client, federationIssuerID is a string;
// newBody, query and updateBody have the params types named above
created, err := client.Organization.Federation.Issuers.New(ctx, newBody)
page, err := client.Organization.Federation.Issuers.List(ctx, query)
issuer, err := client.Organization.Federation.Issuers.Get(ctx, federationIssuerID)
updated, err := client.Organization.Federation.Issuers.Update(ctx, federationIssuerID, updateBody)
```